A filled-in text field does not necessarily say anything, and a blank or one-word close-out note does not show that a repair was simple. For that reason a diagnosis should disclose its coverage, as in this sample wording: "Nine prior work orders on this asset. Four have substantive close-out notes; five say only 'repaired' or similar. The pattern below rests on those four." Stating that fraction, and not over-reading terse entries, is what the breakdown-diagnosis skill in Anthropic's Claude for Manufacturing plugin instructs, citing the shared file `absent-is-not-zero.md`.